An empty `{}` arriving without any error, in a field that should hold data, points to a dictionary type in a Claude structured outputs schema. The Claude Python and TypeScript SDKs turn such a field into a keyless object when sending it. Replacing it with an array of `{key, value}` items fixes the problem, as does naming each key. The types to look for are `dict[str, float]` in Python and `z.record()` in TypeScript.